Output quality across languages has to be weighed against what a Claude model costs and how quickly it responds. A developer serving non-English users makes that trade-off by comparing model tiers, which the Models overview supports. The Global-MMLU multilingual scores for Claude Fable 5.2, Claude Opus 5.6, Claude Sonnet 5.6 and Claude Haiku 5.5 are not for ranking models: each score is a percentage of that same model's English score and is meant for comparing languages within one model.